Market analysis should show up under `research` in usage reports, so where do you begin? Start by looking up the `team` category, known as a tag key. If that key requires `research` to be added as a value, add it next. Then locate the ID of the claude.ai project. The final action, sent through the Admin API, is setting the project tag, a Claude Enterprise beta label, after which reports count the project's usage under that value.